**Q: Layout of the Skills cookbook in claude-cookbooks? How many notebooks, and are they all finished?**

The Skills cookbook, found in `skills/` of anthropics/claude-cookbooks, has three progressive Jupyter notebooks in `notebooks/`:

- `01_skills_introduction.ipynb`
- `02_skills_financial_applications.ipynb`
- `03_skills_custom_development.ipynb`

Not all of them are marked complete. The cookbook's CLAUDE.md labels the second and third as WIP (work in progress).

Alongside the notebooks, `sample_data/` contains financial datasets for the examples, `custom_skills/` is the area for developing custom skills, and `outputs/` receives generated xlsx, pptx and pdf files. The module `file_utils.py` has helper functions for the Files API, and `docs/` is used for implementation tracking.